About 3,900 lines of Python under `src/agentpolicy/`, a hook of 80 lines and the policy files make up what an adopter of Anthropic's `openshell-policy` quickstart takes on. Polling for work, managing the sandbox lifecycle and handling tokens are not reimplemented; the sibling `openshell` quickstart keeps those jobs. The connection between the two is the policy hook in the script `../openshell/on-work.sh`, named `ON_WORK_HOOK`.